While Claude was busy with another step, a translation agency's batch job emitted two progress notes and then a completion notice. The developer's loop would create three blocks for that one job.

With async tools on the Claude Messages API, a slow call is first answered with `status: "running"`, and anything sent for it afterward is a late result. A `user` message can carry only one result for each call. Join the pending outputs into a single `tool_result` block, put a line break between text outputs, and use the `status` of the newest:

```json
{
  "type": "tool_result",
  "tool_use_id": "toolu_01",
  "content": "Job 7: chapter 1 translated\nJob 7: chapter 2 translated\nJob 7 has finished.",
  "status": "completed"
}
```

Had the newest output been another progress note, the block would carry `"running"`. One join is off limits: don't merge a late output into the call's first running result.